Connecting Spark to ExaCS, Fusion ERP REST, Fusion BICC, EPM Cloud Planning or Essbase 21c is covered by connector skills in one Claude Code plugin, as are OCI Streaming (Kafka), OCI Object Storage and Apache Iceberg. All eight sit alongside the Oracle Autonomous Database family in the listing for Oracle AI Data Platform Workbench Spark Connectors.